When you are debugging a Rust application and want to watch every request that goes to the Claude API and every response that returns, the beta Anthropic Rust SDK can log them. Start the program with `RUST_LOG=anthropic=debug` in its environment, and make sure that your code has added a subscriber, such as:

```rust
tracing_subscriber::fmt::init();
```

A subscriber is part of the setup because the SDK sends its log output through the `tracing` crate.